Two analysts at the same agency gave a new client, an online pet-supply shop, different answers about return on its advertising. The shop has many ad accounts, and each analyst had added them up and calculated the ratio in her own way. Their manager, Anil, wants this settled before the next call.

`client-setup` in the Whatagraph Marketing plugin for Claude addresses the cause. It sets up one view of a client's marketing in Whatagraph so that every answer uses the same numbers. It rolls many ad accounts into one source, puts spend next to revenue or leads, and defines ROAS (return on ad spend), CPA (cost per acquisition) or CPL (cost per lead) once. For the pet shop, Anil would combine the accounts, place spend beside revenue and fix a single ROAS definition.